# Review Notes on Two Draft MCP Nominations

One stated aim of SEP-2148 (MCP Contributor Ladder, created 2026-01-15, status Final) is accountability in how the Model Context Protocol project advances people. It holds that informal promotion is inconsistent and opaque, and that a formal ladder offers clear expectations, a common vocabulary, and self-nomination with less gatekeeping. These two drafts are read against its checklists.

## Draft 1: Community Moderator

```
**Nominee:** example-nominee
**Sponsor:** example-sponsor (Maintainer)

**Requirements:**
- [x] Member status
- [ ] Links to demonstrated good judgment and composure in community interactions
- [x] Confirmed understanding of the MCP Code of Conduct and community guidelines
```

- The sponsor is ineligible. A Community Moderator nomination needs a Core Maintainer or Lead Maintainer.
- Links showing judgment and composure are still missing.
- The sponsor attestation was dropped. The sponsor has to confirm that the nominee can handle sensitive situations with discretion and fairness.

## Draft 2: Maintainer (requirements portion)

```
- [x] Member for 6+ months with sustained, high-quality contributions
- [ ] Links to demonstrated leadership in WG, IG, or significant initiatives
- [ ] Evidence of representing MCP's interests above employer/organization interests
- [x] Deep understanding of MCP vision, roadmap, and design principles
- [ ] Security and governance onboarding completed (or scheduled)
```

- WG means Working Group and IG means Interest Group. Leadership of a significant initiative also satisfies that line, provided links are supplied.
- Evidence is needed that the nominee puts MCP's interests ahead of an employer's or organization's.
- Onboarding need not be finished, because a scheduled one counts.